**Sign-ins and addresses while browsing from an SSH session in Claude Desktop**

A sign-in made in one SSH session does not carry to another and is gone after quitting Claude Desktop. Localhost (the user's computer) and private-network addresses have to be typed in order to open, and typing does not help for an intranet site with a public-looking name, which stays unavailable. These rules belong to the Browser pane in SSH sessions and were introduced as a breaking change in v3.1623.0 on 2026-10-20.